**My teammate's function fetches a web image, buffers it and encodes it, all just to show it to Claude. That feels like a lot of steps. Is it?**

For an image that is already hosted online, those steps can go. The Claude API accepts a reference to the address: use a `type: "image"` block whose `source` is `{ type: "url", url: "https://example.com/image.png" }`. The code reads no file and does no base64 encoding. In the TypeScript SDK:

```typescript
const response = await client.messages.create({
  model: "claude-opus-5-6",
  max_tokens: 16000,
  messages: [
    {
      role: "user",
      content: [
        {
          type: "image",
          source: { type: "url", url: "https://example.com/image.png" },
        },
        { type: "text", text: "Describe this image" },
      ],
    },
  ],
});
```

Keep the encoding path for pictures that exist as local files, which travel with `source.type` set to `"base64"`.